**Q: Order check: history ends user → assistant. New operator instruction is ready. Send it now or hold it?**

Hold it. In the Claude API, a mid-conversation `role: "system"` message (an operator instruction placed inside `messages`, on models that accept system messages) goes after the newest user message. With Claude's turn last, you wait until the next user message is in place and append the system message behind it.

That next user message need not be typed by a person. One that carries tool results counts too, so during a tool loop the instruction can follow the results you send back. Placement is enforced: a request that breaks the placement rules gets a 400 error.